**An NDA review that leaves decisions to the lawyer**

A first review can put its recommendation at the top, flag the points a lawyer has to decide, and close by stating its sources and assumptions, all in a doc. It can also stop there, with nothing sent, signed, or forwarded. That is the design of the example skill in the Claude for legal tutorial, a saved workflow that a reviewer runs in Claude by typing `/nda-first-review`.